The invoice and the estimate disagree at a home-renovation startup. Its developer priced a Claude API design assistant by reading the code, sizing the prompt plus one reply, and multiplying by the number of customer messages. The monthly bill is well above that total.

Comparing an estimated baseline with any known monthly bill is the right sanity check, and a divergence usually has one cause: the single-turn estimate missed the growth of multi-turn conversation history. A homeowner's tenth message arrives with the earlier turns behind it, so it is a larger request than the first.

To correct the baseline, the developer can measure a whole realistic conversation with `count_tokens`, which counts without running inference. If the app logs its `usage` objects, rolling them up per task rather than per request gives a baseline from real history at no cost.